**Q: I'm new to the Claude API. When a tool search runs, where in the response do I see which tools it found?**

Look for a content block with `type: "tool_search_tool_result"` in the beta Messages response (`POST /v1/messages`). That block has a `tool_use_id` string and a `content` field, and `content` is either an error object or a search result of type `tool_search_tool_search_result`. The search result lists the tools in `tool_references`, an array whose entries have `type: "tool_reference"` and a `tool_name` string.

```json
{
  "type": "tool_search_tool_result",
  "tool_use_id": "<tool use id>",
  "content": {
    "type": "tool_search_tool_search_result",
    "tool_references": [
      {"type": "tool_reference", "tool_name": "get_weather"}
    ]
  }
}
```

Check the `type` of `content` before reading `tool_references`, because the error object, `tool_search_tool_result_error`, has `error_code` and `error_message` instead.